**Q:** I've been told `multiagent_20261001` updates are merges, so I've been sending only what's new. Is anything in there not merged?

**A:** Two things are replaced, even when `agents.update()` merges your `multiagent_20261001` block into a Claude Managed Agents (beta) agent that already has that type.

First, a `predefined_agents` list that you send replaces the stored list. To add a fourth agent to a list of three, send all four.

Second, a member of the block that you send with a `type` other than the stored one is replaced whole. Moving `workflows` from `disabled` to `enabled` is such a change, so send its `inline_agents` and `predefined_agents` along with the new `type`. Outside these two cases, a key you omit keeps its stored value.